**We pull requesters for several connectors and merge the rows into one report. Do I need to tag each row with its connector myself?**

No tagging is needed. Each entry returned by List Connector Request Requesters in the Claude API repeats `directory_connector_id`, which tells you the Connector Request that the entry belongs to. The value is the ID of the connector's listing in the connector directory, prefixed `mcpd_`. It is the ID you put in the path, `/v1/organizations/connector_requests/{directory_connector_id}/requesters`, and it matches `directory_connector.id` on Connector Requests and Connector Request Blocks.

Each call covers one connector, so merge the results and group on that field. The Connectors API is in beta (`anthropic-beta: ce-connectors-2026-09-16`), for Claude Enterprise organizations only, and unavailable with HIPAA readiness enabled.